One tool in an architecture firm's design assistant renders a 3D walkthrough, and each render takes minutes. The developer's agent loop on the Claude API simply blocks until the render returns, so the architect stares at a frozen session.

For a custom tool that takes minutes to run, the latency lever is async tools. They belong to the family of fixes for time lost between model calls, alongside concurrency, caching of repeats and timeouts, and they are the one aimed at a tool this slow. The assistant's near-instant tools, such as its material lookup, are not candidates.

Side effects and ordering need attention first. The firm also has a slow publishing tool that overwrites the client's shared model and must run after the render. When async tools have side effects or an order like this, their output needs to be handled safely.